# Stating what "done" means: rubrics and iterations in Claude Managed Agents

An instruction tells an agent what to do. An *outcome* in Claude Managed Agents adds a written standard for the finished work, called a *rubric*. After the client sends a `user.define_outcome` event, the harness grades every iteration against that rubric and the agent revises its deliverable until it passes.

A rubric can be plain Markdown held in a string. The starter version for a competitor-pricing report reads:

```typescript
const STARTER_RUBRIC = `# Report rubric - starter, tune the criteria
- Output is a single \`report.md\` in /mnt/session/outputs/
- Every claim cites a source URL
- Includes a summary table with one row per competitor
- Prices are current as of the run date and each row says where it was read from
- No placeholder text, TODOs, or empty sections remain
`;
```

Line one fixes the file and its location. Lines two and four concern sourcing, line three sets the structure, and line five rules out unfinished material. The heading itself says that these criteria are meant to be tuned.

In the TypeScript SDK the string is wrapped in a `rubric` object of `type: "text"` and sent to the session with a `description` of the deliverable:

```typescript
await client.beta.sessions.events.send(session.id, {
  events: [
    {
      type: "user.define_outcome",
      description: "Write a competitor-pricing report as report.md",
      rubric: { type: "text", content: STARTER_RUBRIC },
      max_iterations: 5,
    },
  ],
});
```

The last field bounds the loop. Leaving `max_iterations` out yields 3, this example raises it to 5, and 20 is the largest value allowed. The event takes the place of a `user.message` kickoff, so the client sends one of the two and not both.